A founder preparing a pitch built a small Python research helper. She asks it, "What are the top AI startups?" and gets a useful list. To dig into funding, she now copies that list into every later prompt by hand.

Her helper relies on `query()`, the stateless function of the Claude Agent SDK, and her work has outgrown it. Each call is independent, so asking "How are they funded?" on its own gives the second query no context about which startups are meant.

`query()` is the wrong tool for three kinds of work: multi-turn investigations that build on previous findings, iterative refinement of initial results, and complex analysis that requires sustained context. Her funding research is the first kind. She should move it to `ClaudeSDKClient`, the SDK class that maintains conversation history across multiple queries, and keep `query()` for one-off questions.